`cma-server check-mail` tests email on a self-hosted Claude Managed Agents server: it sends one message to the `-to` address and reports whether the SMTP server accepted it. Repeat it for each recipient. On Docker Compose (swap `linux_amd64` for `linux_arm64` on an Arm host):

```bash
docker compose exec cma-server /opt/cma-server/bin/linux_amd64/cma-server check-mail \
  -config /etc/cma-server/config.yaml -to user@example.com
```

On Kubernetes:

```bash
kubectl -n cma-server exec deployment/cma-server -- /usr/local/bin/cma-server check-mail \
  -config /etc/cma-server/config.yaml -to user@example.com
```